**Which permission settings can make a Managed Agents tool call wait for my sign-off?**

Two of them. In Claude Managed Agents, a call that needs the client's decision is said to evaluate to `ask`. That happens when the tool is configured with `permission_policy: { type: 'always_ask' }`. It also happens when the tool has `permission_policy: { type: 'auto' }` and the server reached no determination about that particular call. A tool on `auto` can therefore still produce approval requests, and your client needs a handler for them. In both cases the tool-use event carries `evaluated_permission === 'ask'`, and you answer with a `user.tool_confirmation` event.